An agent skill is a set of rich, structured instructions for an agent workflow. Carrying such instructions over the Model Context Protocol (MCP) raises three questions: how a skill is found, how it gets distributed, and how it is consumed. Defining the answers to all three is the chartered job of one MCP body, the Skills Over MCP Working Group.